**Q: Setting up Claude Tag's self-hosted Agent Proxy on a VM. Where does the binary come from, and why is the machine reaching `downloads.claude.ai`?**

The self-hosted Agent Proxy (public beta), which carries outbound traffic for sessions in a self-hosted environment, has its own Claude Code. On a VM and in Kubernetes, that Claude Code downloads the proxy's binary from the Anthropic API.

On a VM, that Claude Code is itself installed and updated from `claude.ai` and `downloads.claude.ai`, which explains the traffic you see. The proxy's `doctor` command also checks that it can reach `downloads.claude.ai`. These connections are separate from the running proxy's own calls, which go to the Anthropic API and to no other Anthropic address.